A freelance developer maintains connectors for three clients and is planning next week's hours. She has seen that Claude.ai changed how it sets up sessions with outside servers, and she needs to know whether to schedule rework on her clients' servers.

By the draft's own account, she does not. The draft announcement "Reduced MCP session initialization overhead," in Anthropic's anthropics/claude-ai-mcp GitHub repository, lists its type as Improvement. Under the heading Action Required it states: "No action required. This is a performance improvement." The change it describes is that Claude.ai performs fewer round-trips when setting up a session with an MCP (Model Context Protocol) server, which makes connections faster.

Because the document is marked "Draft - needs comms review," she can treat its wording as unfinished. Subscribing to the Announcements category in the repository's Discussions would notify her of breaking changes and deprecations.